`AuditEntityType` names the kind of entity that an event affected in Claude Enterprise audit logs. It has seven values, listed here with their metadata:

- `account`: `email_address`
- `invite`: `role`
- `chat_project`: `is_private`
- `chat_project_document`: `project_uuid`
- `chat_conversation`: `project_uuid`, if the conversation is part of a project
- `file`: no metadata
- `sso_connection`: `connection_type`, `state`, `domains`

The value appears in the `type` field of an entry's entity info.